**Q: Before evaluating the Text-to-SQL cookbook from claude-cookbooks, I have to run promptfoo's init command to create a config, correct?**

No, that step can be skipped for this example. The `evaluation` directory of the Text-to-SQL with Claude cookbook, in Anthropic's claude-cookbooks GitHub repository, already contains an initialized `promptfooconfig.yaml` file. Because that Promptfoo configuration file is provided, you do not need to run this command:

```
npx promptfoo@latest init
```

Once node.js and npm are installed and your `ANTHROPIC_API_KEY` environment variable (or any other key your selected providers require) is set, you can `cd` into `evaluation` and run the evaluation with the existing file, passing it as `-c promptfooconfig.yaml`.